**Q: I've kept books for years and I'm picky about layout. How is the profit and loss sheet arranged in the close packet from Anthropic's small-business plugin?**

A: In the month-end-prep skill's close packet (an xlsx workbook plus a one-page PDF), the P&L sheet is a formatted copy of the ledger's P&L for the target month. It has two columns, Category and Amount, and gains a month-over-month comparison column if prior-month data is available. The required rows come in this order:

1. Revenue subtotal
2. COGS subtotal
3. Gross Profit (bold)
4. Gross Margin % (bold, formatted as %)
5. Operating expenses by category, each on its own row
6. Total Operating Expenses
7. Net Income (bold)